Printing the CA (certificate authority) fingerprint is step one of removing a Claude Enterprise MCP tunnel install, and it covers every install of the tunnel. Stopped installs count, and so do installs that share a cluster or host. On Helm, use each install's own name and cluster context. On Docker Compose, use each one's own deployment directory. Record the result per install. An added Docker Compose host relies on its first host's CA, so write down each of that first host's fingerprints for it.